**Q: I changed `discover` on a connector in our Claude add-in config, but colleagues with PowerPoint open still see the old "Connect" button. Did my change not take?**

The button may simply be stale. In the Claude Office add-ins on a third-party platform (Amazon Bedrock, Vertex AI, Microsoft Foundry, or an LLM gateway), the `discover` field of an `mcp_servers` entry decides whether users sign in to that MCP server with OAuth, and the add-in acts on it when it loads. An add-in that is already running can keep showing the old "Connect" button until it reloads. Ask users to restart Excel, PowerPoint, Word, or Outlook. Those using Office on the web should reload the page.